**Do I need to restart Claude Code after editing settings?**

*Old habit: every time I change my settings file, I quit Claude Code and launch it again so the change gets picked up. A teammate laughed at me for it. Is the restart still needed?*

Your teammate has a point. Claude Code 1.0.90, released August 25, 2025, made settings file changes take effect immediately, with no restart required. From that version, you could edit the settings file while a session was running and the change applied without quitting and relaunching. The restart habit belongs to versions older than 1.0.90. To see where your installation stands, run `claude --version`.